To begin a spoken conversation in the Claude mobile app, a user taps the sound wave icon. A phone is where Anthropic says the experience works best, although desktop and web were covered by the release too. Every chat user on those three platforms got access, in beta, when Anthropic announced the update to Claude's voice mode on July 23, 2026.